**Moving Claude Code off developers' own cloud credentials**

An organization can have developers sign in with `/login` so that their own Google Cloud or Azure credentials don't sign Claude Code's model requests. In Claude Code 2.1.345 or later, prompts are refused until that sign-in is done, although any computer that gets a cloud credential from its managed settings holds on to it. For connections with in-app Workforce Identity or in-app Entra ID sign-in on the `broker` flow (the OS identity broker for Microsoft Entra), an administrator gets this behavior by enabling **Allow Claude Code to sign in with the browser instead of the Entra broker**.